**Q: Our token endpoint resolves to a private address on a separate hostname from the issuer. Will a self-hosted Claude Managed Agents deployment be able to trade grants there?**

That layout breaks a rule: a token endpoint on a private address must share your issuer URL's host. The requirement is part of the metadata that an authorization server publishes to accept workload authorization grants, the JWTs that the deployment signs and trades for access tokens.

Serve that metadata in RFC 8414 or OpenID Connect form, with no redirect. It needs the exact `issuer`, the JWT bearer grant type listed in `grant_types_supported`, and a `token_endpoint` that uses `https` and has no query.